While testing a prompt on the Claude API, Darius prints Claude's answers to the console and then struggles to match each answer with the input that produced it. He also has nowhere tidy to attach a score.

The Python function `run_test_case`, from the evaluation pipeline in the Claude Academy course "Building with the Claude API", keeps these pieces together. It calls `run_prompt` (the function that merges a test case into the prompt template and returns Claude's output), grades the result, and returns one dictionary:

```python
def run_test_case(test_case):
    output = run_prompt(test_case)
    # TODO - Grading
    score = 10
    return {"output": output, "test_case": test_case, "score": score}
```

Each answer now travels with its original test case and a score. The score of 10 is a hardcoded placeholder, so Darius must replace the `TODO` line with real grading logic before the numbers say anything about quality.